Claude's Memory feature is on by default for four plans: Free, Pro, Max, and Ultra. The Claude changelog states this default in its entry announcing that memory works across chat and Cowork in the cloud. Team and Enterprise plans are handled differently, since memory there is off for individual users until they turn it on.